One organization's compliance settings can block an entire remote session listing in the Compliance API. If any organization in the request's scope, or the organization that the key belongs to, disallows listing its remote sessions through the Compliance API, `GET /v1/compliance/apps/sessions/remote` gives back no sessions at all rather than a partial list. Nothing in the error says which organization caused it. The status is 403, and `error.details` carries the `error_code` value `organization_compliance_restricted`.